**Synchronous or asynchronous: choosing by urgency on the Claude API**

Ask whether a person or a deadline is waiting on the response. If so, make a synchronous Claude API call. If nobody is waiting, as with an eval that runs every night or an exploratory pass over a dataset, asynchronous processing is the better match. Such jobs typically finish long before their 24-hour limit, but the limit marks when the job expires and is not a service-level agreement on delivery time. The asynchronous option for this unhurried work is the Batch API.